**Headers of Archive Tunnel**

Archive Tunnel, the Claude API endpoint `POST /v1/tunnels/{tunnel_id}/archive` that irreversibly archives an MCP tunnel, accepts two optional string headers: `anthropic-version` and `anthropic-workspace-id`. Alongside them goes `anthropic-beta`, which must carry `mcp-tunnels-2026-06-22` because the Tunnels API requires it. The Tunnels API is in research preview and may change without a deprecation period.